Callers that want to iterate over Claude Managed Agents session events without caring which came from history and which arrived live can use a generator. It must open the stream before fetching history, pass over events not yet processed, and suppress repeated IDs. In Python, `connect_with_consolidation` does all three:

```python
def connect_with_consolidation(client, session_id):
    stream = client.beta.sessions.events.stream(session_id=session_id)
    history = client.beta.sessions.events.list(session_id=session_id)

    seen = set()
    for ev in history:
        if not ev.processed_at:
            continue  # still queued
        seen.add(ev.id)
        yield ev
    for ev in stream:
        if ev.id not in seen:
            seen.add(ev.id)
            yield ev
```

Call it on each connect and reconnect.